**My Create Session response has `budget: null` and `archived_at: null`. Did something fail? And what's `async_tools`?**

Nothing failed. In the Managed Agents session object (beta, returned by `POST /v1/sessions`), `budget` is the session's enforced spend ceiling, and null means no budget is set. Omitting `budget` from the request creates an uncapped session. `archived_at` holds the date-time when the session was archived and stays null otherwise.

`async_tools` reports whether the agent can keep working and respond to messages while its tool calls are running. The request parameter of the same name defaults to disabled and is supported on select models only. Asking for `enabled` on a model that lacks async tool support makes session creation fail with an error.